**Post-incident review (illustrative): a batch job outruns its spend limit**

*Platform: Claude Models on Google Cloud (Anthropic managed)*

**Background.** A catalog team opened `platform.claude.com/spending/spend-limits` in the Claude Console and found **Monthly spend limit** showing the cap of its usage tier, which is what the field displays until an organization sets a value. (For a tier with no cap, it reads **No limit set**.) The team entered a lower number and added a recipient for spend limit emails, since a limit requires at least one.

**What happened.** A product-description job used far more tokens than planned. Requests went on succeeding after spend had crossed the limit, and later began returning the spend limit error.

**Why the stop came late.** Recent usage can take a few hours to count, so neither a limit nor the tier's cap blocks traffic at the moment it is passed. The organization pays for usage in that gap. Spend is also counted at list prices, before discounts.

**What was misdiagnosed.** The responder assumed the service was out until the first of the month. That describes a different event: reaching the monthly spend cap of the Start, Build, or Scale tier pauses API usage until the next month. This incident involved a limit the organization had set itself, and such a limit produces the spend limit error.

**If it had been the tier cap.** Raising the cap or restoring access early means requesting higher limits from the Console's Rate limits page, and stating the need for a higher cap under **What are you building, and why do you need higher limits?**. Organizations with HIPAA readiness, zero data retention (ZDR), or customer-managed encryption keys (CMEK) turned on contact their Anthropic account representative or sales instead.